**My shell script builds the Managed Agents stream URL with `event_deltas[]=agent.message` unquoted. A reviewer flagged the line. Why?**

The reviewer is right, because a shell reads `[]` as a glob pattern. The `event_deltas[]` query parameter opts a Claude Managed Agents (beta) stream in to live previews, and any URL containing it should be quoted when you build the request in a shell:

```bash
path="/v1/sessions/$SESSION_ID/events/stream?event_deltas[]=agent.message"
```

Keep the quotes wherever you use the value afterwards, as in `"$path"`. A second option is to percent-encode the brackets as `%5B%5D`, which also works:

```bash
path="/v1/sessions/$SESSION_ID/events/stream?event_deltas%5B%5D=agent.message"
```

The same care applies to the session thread stream endpoint, which accepts the parameter too.